Parallel tool calls in Claude Code, meaning several tool calls issued in one batch, changed in version 2.1.161. A failed Bash command no longer cancels the other calls in the same batch. Each tool now returns its own result independently, so the remaining calls are not dropped because one Bash command in the group failed.